A bootcamp instructor preparing a lesson gets stuck on a question he expects from students: why does text the model writes cost more than text it reads?

Lydia Hallie's Claude Code article from August 14, 2026 explains that a request goes through the GPU in two phases. During prefill, the model reads the input tokens: the system prompt, `CLAUDE.md`, the user's message, the files Claude has read and the output of commands it ran. During decode, it writes the output tokens: its thinking, its tool calls and the visible text.

Decode happens one token at a time. A 200-token response is 200 runs of the model, one after the other. Per token, decode keeps the GPU busy much longer than prefill, and Hallie gives that as the reason output is priced at roughly 5x input.